**What does the Anthropic crypto statement actually grant?**

*I'm reviewing a teammate's pull request that limits our KMS key to certain Claude workspaces. Which role and actions should I expect in the statement called AllowAnthropicCMEKCrypto?*

Expect two actions and one principal. In the AWS KMS policy for an Anthropic customer-managed encryption key (CMEK), the workspace-limited `AllowAnthropicCMEKCrypto` statement allows `kms:Encrypt` and `kms:Decrypt` for the role `arn:aws:iam::915198916910:role/anthropic-cmek-client-us`, and its resource is `"*"`. Compare the pull request against these fields:

```json
"Effect": "Allow",
"Principal": {
  "AWS": "arn:aws:iam::915198916910:role/anthropic-cmek-client-us"
},
"Action": ["kms:Encrypt", "kms:Decrypt"],
"Resource": "*"
```

The workspace restriction isn't expressed in any of these fields. It lives in the statement's `Condition` block, which matches your organization ID and the compartment IDs that identify the allowed workspaces.